Claude's memory tool has one listed API surface on Claude Platform: the Messages API, where its status is "Available" for all models. The tool gives Claude a directory of files under `/memories` that it can create, read, update and delete, and those files persist between sessions. Model coverage spans the Fable, Mythos, Opus, Sonnet and Haiku lines, including IDs such as `claude-fable-5-2`, `claude-opus-5-6`, `claude-sonnet-4-6` and `claude-haiku-4-5-20251001`. The feature is stable rather than beta.